# Migration Note: Claude Cowork's Move to the Cloud on October 6, 2026

This change applied to Pro, Max, and Ultra plans. From October 6, 2026, new Claude Cowork tasks on those plans ran in the cloud, on Anthropic's servers, whichever surface started them.

**What was removed.** The "Only on your computer" option disappeared from Settings > General, which left no setting for choosing where a task runs. Anyone still set to run Cowork only on their computer was moved to the cloud the next time they opened the desktop app and saw a notice. No setup was needed, and switching back was not possible.

**What happened to existing work.** Tasks begun on the computer before that date stayed there and could be worked on until finished. Each displayed a banner saying that it runs only on this computer. Scheduled tasks were treated differently: those created on the computer moved to the cloud automatically.

**How to keep new work local.** Claude Code in the desktop app is the route for new tasks that run only on your computer. It runs there and keeps your folders and history there. A Cowork task can come along:

1. Open the task and select "Download task data."
2. Unzip the download and open the folder in Claude Code.
3. Run this command to pick up with your context:

```
/port-task-data
```

For a copy of everything and not just one task, select "Export your Cowork data" on the card on the desktop home.